"Compliance Access Key" and "Analytics API key" appear as two blank fields on the setup form of a reporting tool that a language-school network has bought. The developer installing it searches claude.ai for two separate products with those names.

Both names refer to the same kind of credential: an Enterprise Admin API key, the key that programs use to manage and report on a Claude Enterprise organization. The label follows from the scopes on the key. A key that holds only Compliance API scopes is also called a Compliance Access Key. A key whose only scope is `read:analytics` is also called an Analytics API key.

To fill the form, the network creates two Enterprise Admin API keys in the **Keys** section of the API settings page in claude.ai, one with Compliance API scopes alone and one with `read:analytics` alone.